`require-tests-run` is an example rule included with hookify, a plugin in Anthropic's `anthropics/claude-plugins-official` GitHub repository that creates custom hooks from markdown configuration files. The rule is stored at `plugins/hookify/examples/require-tests-stop.local.md`. Its job is to block Claude from stopping if no test commands appear in the transcript. The file name and the rule name differ: the file is called `require-tests-stop.local.md`, while the `name` field inside it reads `require-tests-run`.